**Q: Our handler does check state and rejects messages that arrive too early. So Claude Security's early reachability audit has nothing to flag there, right?**

Not necessarily, because the timing of the check matters. The early reachability audit, stage 2 of the attack-surface-analysis skill in the Claude Security plugin for Claude Code, defines a gap called "parse before state check." It exists when a state guard is present but the message body is parsed, decompressed, or verified before that guard runs. In that case everything the parser touches is early-reachable, meaning it executes before the protocol state that should gate it, even though the message is eventually rejected. Your handler is correctly gated only if the rejection happens at dispatch, before the body is touched.